**The compiled schema cache in Claude API structured outputs**

A compiled schema is what the structured outputs feature of the Claude API produces from the schema that defines a response's shape. Compiling takes time, and a schema that is new or has been changed pays that wait once. The compiled form is then cached, though only for a while after its last use. Three practices follow for latency-sensitive code: keep schemas stable, keep the tool set stable, and do not generate schemas per request.